Policy that exists only on users' devices doesn't follow them into Claude Desktop SSH remote sessions, because the Claude Code engine on the host ignores the Claude Code managed settings of the device. Plugin hooks copied to the host therefore run without a control that those device settings install. Administrators close the gap by using every host's own managed settings to install the same policy mod.